**My tools have cryptic internal names like `wx_fc_v2`. With regex tool search on the Claude API, does Claude have to guess the exact name?**

No. On models that support the tool search tool, such as `claude-opus-4-8`, Claude uses broad patterns like `".*weather.*"` with `tool_search_tool_regex_20251119`, not exact matches. The search also covers descriptions, argument names, and argument descriptions.

That pattern wouldn't match `wx_fc_v2` by name, so put common keywords in the description to make the tool more discoverable:

```json
{
  "name": "wx_fc_v2",
  "description": "Get the weather forecast for a location",
  "input_schema": {
    "type": "object"
  },
  "defer_loading": true
}
```

With "weather" and "forecast" in the description, a broad pattern built on either word finds the tool, and matching ignores case.